When a whole quarter passes without a single playbook amendment, Anthropic's On-Call Kit advises against reading it as proof of perfect playbooks. The graduation path may have stalled, so the thing to check is whether lessons.md entries are still being promoted. Alongside that check, teams keep watching time-to-first-diagnosis, the human-agreement rate and the escalation rate. This guidance makes up the ongoing evaluation bar in the kit's `eval/replay.md`.